An offboarding script at a subtitle translation agency does one thing: it removes the departing engineer's Google Cloud roles. On her last afternoon, an agent she started is still working through a film, and her nightly job remains on the calendar.

The agency runs Claude Managed Agents (beta) on Claude Models on Google Cloud (Anthropic managed). There, revoking Google Cloud access stops neither a running session nor a scheduled deployment, which starts sessions on a schedule. Each needs the Managed Agents stop steps:

1. Send `user.interrupt` by itself.
2. Pause the deployment, or archive it to end the schedule permanently.
3. Rotate any possibly exposed key at its issuing service.
4. Send a `user.message` asking the agent to stop open workflow runs.
5. Wait for `idle`.
6. Archive the session, or delete it once the history isn't needed.

Subtitles already written remain, since an interrupt undoes nothing.